Someone in regulatory affairs at a medical device or pharmaceutical company may have to work out a product's regulatory pathway and prepare a clinical trial protocol, with no wish to write code from scratch for it. Claude has a sample skill aimed at that audience, available through Claude.ai and Claude Code. It is the Clinical Trial Protocol Draft Generation demo skill, which generates initial phase 2 or phase 3 protocol drafts.